`slack_workspace` is a settings level that appears under `sources.environment_id`, `sources.guest_policy` and `sources.instructions` in the `anthropic_beta_claude_tag_slack_workspace` data source of the Anthropic Terraform provider. The `sources` block says, for each setting, which level its value comes from. The `slack_workspace` level carries one read-only string, `slack_workspace_id`, which is the workspace's identifier and starts with `slws_`.

```
sources.environment_id.slack_workspace.slack_workspace_id
sources.guest_policy.slack_workspace.slack_workspace_id
sources.instructions.slack_workspace.slack_workspace_id
```